A consultant advising a regional grocery chain must bring a shortlist of first AI projects to Monday's steering meeting, and she wants options that pay off quickly.

Anthropic's Enterprise AI Transformation Guide for Retail recommends three strategic pilot projects that it says deliver rapid value for retail organizations:

1. Demand forecasting and inventory optimization, in which systems generate inventory recommendations that human buyers and planners review before action.
2. AI-powered customer service and support, in which virtual assistants handle routine inquiries and complex issues route to human agents.
3. AI-powered content generation and marketing optimization, in which systems produce content at scale and humans review it before publishing.

For each of the three, the guide explains why the pilot builds operational confidence and what value it brings. She can present them as one option each for inventory, service and marketing.